# How auto mode checks actions in Claude Code, and what the eligibility notice means

Auto mode is a Claude Code permission mode in which a classifier reviews actions, such as shell commands and network requests, before they run. The review can happen in two places. Wherever server-side checks are on, the server carries out most of the checks inside the model requests that the session already sends. When the server's checks don't reach a session, Claude Code falls back to sending classifier requests of its own.

Claude Code announces the fallback with this notice:

```text
We're changing auto mode to no longer charge for classifier requests in Claude Code. However, this session isn't eligible.
```

The notice doesn't mean that auto mode has stopped. The mode keeps working, and Claude Code's own classifier requests count toward the account's token usage as they did before. The exception is when the API has stopped accepting those requests.

An LLM gateway or proxy that sits between Claude Code and the API is the most common reason for the notice. If Claude Code can identify the gateway, the notice gives its name.

At the Claude Code prompt, the notice holds up the work: the action that was about to be checked is paused until the user responds. Pressing **Enter** continues. From that point, the paused action and everything else in the session are checked with Claude Code's own classifier requests, which are billed as token usage as before unless the API no longer accepts them.